**Lookup results from List Slack Workspaces and List Slack Channels**

List Slack Workspaces (with `slack_workspace_id`) and List Slack Channels (with `slack_workspace_id` and `slack_channel_id`) give one of three results in the Claude Tag API, a beta for Claude Enterprise organizations only:

- **One item:** the channel or workspace is set up, so Claude Tag holds its settings record.
- **Empty list:** nothing is set up under those IDs. A channel shared with a whole Slack Enterprise Grid might be stored under the Grid's ID.
- **`404`:** the workspace isn't yours, or it is a Grid workspace that isn't set up.